**When I estimate how full a Claude API conversation's context window is, I add up prompts and answers only. Am I missing something with thinking turned on?**

Yes: Claude's thinking takes up room in the context window too. How much earlier reasoning remains varies, because each Claude model has its own rule for which thinking blocks from earlier turns it keeps.

Suppose Claude Opus 5.5 gets a 2,000-token prompt, thinks for 3,000 tokens, and writes a 500-token answer. On the next turn, those 3,000 tokens come back as input, with the prompt and the answer. A thinking block that stays in the context counts as input at the length of the full thinking, not of its summary. A block that the API strips or drops isn't billed.